Skiers at a mountain resort will soon ask a chat assistant about lift openings and snow depth. The resort reaches Claude through Claude Platform on AWS, and the developer building the assistant has opened the Claude Console, where a tutorial told her to make the secret that her backend sends with each request.

That tutorial covers Developer API keys, the personal, service account and legacy workspace keys created in the Claude Console. Claude Platform on AWS is a special case. It uses keys of its own, and they are created in the AWS Console. She should make the assistant's key there. For how a request carries that key, the instructions to follow are under API key authentication on the Claude Platform on AWS page.